# Briefing: The Bot JID in Zoom Team Chat

**Background.** Anthropic's knowledge-work-plugins repository on GitHub holds, in its partner-built folder, a Zoom plugin for Claude that helps plan, build and debug Zoom integrations. Within the plugin's team-chat skill, a guide titled "Common Issues and Solutions" covers authentication, webhooks, Bot JID, message sending and buttons for Team Chat development. This briefing collects what that guide says about the Bot JID, the identifier of a chatbot.

**Getting one.** The Bot JID exists only once the app's Chatbot feature is enabled. The message "Bot JID not found" therefore calls for a visit to Zoom Marketplace → Your App → Features, where toggling Chatbot on makes the value appear in the Bot Credentials section.

**Using the right one.** A visible Bot JID does not guarantee delivery. If messages still fail to send, the guide points to a wrong format or an environment mismatch and gives three checks:

- The value has the form `<id>@xmpp.zoom.us`, as in `v1abc123xyz@xmpp.zoom.us`.
- Testing uses the Development Bot JID.
- The Account ID matches the account that the bot belongs to.

**Fields that travel with it.** In an outgoing chatbot message the Bot JID is the `robot_jid`, sent together with `account_id` and `to_jid`. Those two companions account for two of the three common reasons the guide lists for messages not appearing in Team Chat. An incorrect `to_jid` is fixed by taking `toJid` from the webhook payload:

```javascript
await sendMessage(payload.toJid, accountId, content);
```

A missing `account_id` has to be added, because chatbot messages require it. The third reason is an incorrect content format.